The /draft-response skill in Anthropic's customer-support plugin prescribes a four-part structure for most customer communications. Acknowledgment / Context takes 1-2 sentences, and the Core Message takes 1-3 paragraphs. Next Steps takes 1-3 bullets that cover what the sender will do and by when, what the customer needs to do if anything, and when the customer will hear back. The Closing is 1 sentence, a warm but professional sign-off that reinforces the sender's availability.